**Our allowlist in `availableModels` isn't strict enough. Can I pin each entry to the exact version, and ban one model outright?**

Claude Code has a key for each job, and both work only in managed settings, the settings your organization deploys. `availableModels` restricts which models users can pick. Adding `availableModelsMatch` makes each model ID entry in that list permit only the version it names. For a hard ban, use `deniedModels`, which blocks specific models even when `availableModels` permits them.

The scopes differ from the allowlist's own. `availableModels` can go in any settings file, but `availableModelsMatch` and `deniedModels` don't belong in `~/.claude/settings.json`, `.claude/settings.json` or `.claude/settings.local.json`. An administrator has to deploy them.